**Our Bedrock setup goes through `InvokeModel`. I figured `bedrock.NewMantleClient` was the standard Go entry point for Claude there. Right?**

For `InvokeModel`, no. That API belongs to Amazon Bedrock's `bedrock-runtime` endpoint, and the Anthropic Go SDK gives you two functions for it: `bedrock.WithLoadDefaultConfig(ctx)`, whose argument is a context, and `bedrock.WithConfig(cfg)`, whose argument is a config value. Use either one.

`bedrock.NewMantleClient` is meant for the other endpoint, `bedrock-mantle`, where it streams over SSE. All three names sit in a single package, which makes them easy to mix up:

```go
import "github.com/anthropics/anthropic-sdk-go/v2/bedrock"
```

Decide by endpoint: `bedrock-runtime` takes one of the two `With...` functions, and `bedrock-mantle` takes the Mantle client.